**What remains after the prerequisites are met**

Repository admin access, permission to create cloud identity resources, and Claude model access are only the starting conditions for routing GitHub workflow inference through a cloud provider. Four items still have to be created. The action needs an identity on GitHub, the cloud account needs a trust configuration, the repository needs secrets that hold values such as a role ARN or a client ID, and a workflow file has to run the action. Together these complete the integration of Claude Code GitHub Actions with Amazon Bedrock, Google Cloud's Agent Platform, or Microsoft Foundry.